Connecting a Claude account doesn't always unlock direct messages with Claude Tag in Slack, because the seat must qualify too. A user in that position can still get an answer right away by mentioning `@Claude` in a channel. The lasting fix comes from the admin who manages the organization's Claude account at claude.ai, who can review the seat assignment; afterward, a new mention in the DM lets Claude resume. Claude signals this situation with a reply beginning "Your Claude account is connected, but it doesn't have access in this organization yet, usually because it needs a seat that includes Claude Code."